**What to install before connecting a Telegram bot to Claude Code**

Connecting a Telegram bot to Claude Code with Anthropic's Telegram plugin depends on an MCP server, and that server needs one piece of software underneath it. A single shell command supplies it:

```sh
curl -fsSL https://bun.sh/install | bash
```

The command installs Bun, which the Telegram plugin's server runs on and which the plugin names as its prerequisite.